**My homemade MCP server listens on a fixed port and writes a lock file. I assumed Claude Desktop launches it once and shares it everywhere. Is that right?**

That assumption isn't safe. Claude Desktop can have several copies of one server from `claude_desktop_config.json` running simultaneously. A typical case is one copy serving chat and a second serving Cowork and the Code tab, where Claude Code runs.

Design the server so that multiple instances can coexist. Four things need attention: a fixed port, a lock file, a data file, and background sync. Your server uses the first two, so confirm that a second copy can run alongside the first before you rely on it in Desktop.